Administrators who want to reuse one set of access policy for Claude Code package it as an agent proxy profile, a named bundle that they bind to parts of the organization. Each profile has a URL-safe `slug`, unique within the organization, along with a `profile_id` like "capp_01HX..." and a display name. When a profile is made, the Compliance API feed at GET `/v1/compliance/activities` captures those values, with `display_name` reflecting the name as of creation. The record's type is `ccr_agent_proxy_profile_created`.